**Do managed lists in Claude Code wipe out a developer's own entries?**

*I've administered other tools where the admin value replaces everything. If I set a managed deny list, do developers lose theirs? Can they delete mine?*

Neither happens. Claude Code's managed values, set by the organization, take precedence over user and project settings, apart from a few security-sensitive exceptions. Array settings such as `permissions.allow` and `permissions.deny` merge: entries from lower-precedence settings are added to the managed ones that apply. A developer can therefore extend your list but can't remove anything from it. Three settings behave the way you remember from other tools. For `fallbackModel`, `availableModels`, and `modelPicker`, the managed value replaces the lower layers with no merging.